`GetAccountWorkspacePolicy` and `UpdateAccountWorkspacePolicy` form a read and write pair for one object on Claude Platform on AWS: your organization's policy for new workspaces. The `Get` action lets an IAM principal see that policy, and the `Update` action lets it make changes. These are `aws-external-anthropic` actions, and a custom policy used to set up Enterprise Frontier Safeguards, which is in beta, should allow them on `Resource: "*"`.